**Can I infer from a plain, non-streaming 402 `linked_organization_billing_unavailable` that the customer's account is suspended?**

You can't. In linked billing (part of the Claude Platform OAuth beta, used to charge Claude API requests to a customer's organization), this code covers two situations. In one, Anthropic couldn't bill the organization before a reply began. Suspension is one example, and the response gives no reason. In the other, Claude had started replying and was cut off, usually because credit ran out, though a suspension can do that too.

Without streaming, both come back as an HTTP `402`, so you can't separate them. Cover both in what you ask of the customer: check their Claude account and billing status with Anthropic, and buy credits on their [Billing page](https://platform.claude.com/spending/billing).